An employee curious about his company's weight management benefit hears that the first step may be a short conversation with an AI, and he wonders what could happen in ten minutes. Wondr Health designed its AI coach, Wonda, for that first 10-minute interaction. Wonda collects the participant's "My Why," then guides goal setting and answers questions. Those answers are grounded in Wondr's actual curriculum through a retrieval augmented generation (RAG) pipeline. Wonda also starts building the kind of trust that leads the participant on to a human coach. The team at Blank Metal, the engineering firm that built it, says, "It's not a generic chatbot, but a purpose-built coaching presence." Wonda was heading into a beta rollout at the time of Anthropic's case study.